`expires_at` tells a developer when a file held by the Claude Files API will expire. Whether it appears for a file with no expiry depends on the request. Through `client.files` with no beta header, the field is `null` for such a file. Requests that send the older `files-api-2025-04-14` beta header receive it only when an expiry was set.

```typescript
import Anthropic, { toFile } from "@anthropic-ai/sdk";
import fs from "fs";

const client = new Anthropic();

const temporary = await client.files.upload({
  file: await toFile(fs.createReadStream("report.pdf"), undefined, {
    type: "application/pdf",
  }),
  expires_in_seconds: 86400,
});
console.log(`Expires at: ${temporary.expires_at}`);
```

This TypeScript needs SDK 0.119.0 or later.